**Our Claude compliance feed has entries about a "Smart Report" being triggered. What is that, and is it something only admins can start?**

A Smart Report is an aggregate analysis of your organization's usage over a date range. It can optionally be scoped to one or more directory groups, to the values of a directory attribute, or to product surfaces.

Admins aren't the only people who can run one. The Claude Compliance API activity `claude_insights_report_triggered` is recorded when an organization admin triggers a report, and also when a delegate does. A delegate is a member whom the organization allowed to run reports on a limited scope. To list these events:

```
GET /v1/compliance/activities?activity_types[]=claude_insights_report_triggered
```